"It answers in #sales but ignores us in #support," a team lead tells Yuki, who administers Claude Tag, the Claude that works in the company's Slack channels. Yuki needs a checklist for why one place responds and another doesn't.

Where Claude Tag answers is set per scope (Slack overall, a workspace or a channel), and three things decide it:

1. The enable switch: Enable Claude Tag in Slack on the Slack page, Enable Claude Tag in this workspace, or Enable Claude Tag in this channel.
2. The Claude Tag version under Advanced: New, or Inherit to take the parent scope's value.
3. For channels with guests and Slack Connect channels, How should Claude work in channels with guests.

If #support gets only a retirement notice, the scope is still on Legacy, the earlier per-user Claude in Slack, which answers in channels with nothing else.